**Using Claude Code worktrees with SVN, Perforce, or Mercurial**

A project kept in Mercurial, Perforce, or SVN can still get isolated working copies in Claude Code, even though the built-in method is `git worktree`. The project supplies its own creation logic, and Claude Code runs it in place of git. Because the default path is bypassed, `.worktreeinclude` goes unprocessed by the CLI, so the script must include a step that copies files like `.env` into the new directory if they're needed there. The extension point for all of this is the WorktreeCreate hook.